**`ant beta:worker poll --on-work` and the work secret**

`ant beta:worker poll --on-work` claims work for a self-hosted Claude Managed Agents (beta) environment and calls your script once per work item. The item arrives as JSON on the script's standard input. Its `secret` field holds the credential that Anthropic issues for that session. Your script passes the value to the worker as `ANTHROPIC_WORK_SECRET` in the sandbox's environment. These Bash lines, which need `jq` on the poller host, read and export it:

```bash
ANTHROPIC_WORK_SECRET="$(jq -r '.secret // empty')"
export ANTHROPIC_WORK_SECRET
```

The sandbox launcher then has to forward the variable, for example with `docker run -e ANTHROPIC_WORK_SECRET`.